Beta is the second stage for a Model Context Protocol (MCP) extension under SEP-3392 (Final, created 2026-09-25). Its specification is kept at `specification/beta/<name>` in an `ext-<area>` repository, and reaching this stage requires an Extensions Track SEP. Real usage is welcome. Any change, breaking ones included, can still be made with approval from an Extension Maintainer (a maintainer listed in the repository's `MAINTAINERS.md`) alone. Breaking changes are expected to be rare, and they are documented. Later protocol changes are recorded in the current MCP specification.